Felix saved each chat message together with its reuse marker, so old markers pile up in his stored history. For prompt caching in the Claude API, the Claude Cookbook tutorial of August 14, 2024 (Anthropic Python SDK, `claude-sonnet-4-5`) keeps history clean with a `ConversationHistory` helper. It stores turns without `cache_control`. Its `get_turns()` method walks them in reverse, emits a copy of the last user turn with ephemeral `cache_control`, and returns the turns in their original order.

```python
class ConversationHistory:
    def __init__(self):
        self.turns = []

    def add_turn_assistant(self, content):
        self.turns.append({"role": "assistant", "content": [{"type": "text", "text": content}]})

    def add_turn_user(self, content):
        self.turns.append({"role": "user", "content": [{"type": "text", "text": content}]})

    def get_turns(self):
        result = []
        user_turns_processed = 0
        for turn in reversed(self.turns):
            if turn["role"] == "user" and user_turns_processed < 1:
                result.append({
                    "role": "user",
                    "content": [{
                        "type": "text",
                        "text": turn["content"][0]["text"],
                        "cache_control": {"type": "ephemeral"},
                    }],
                })
                user_turns_processed += 1
            else:
                result.append(turn)
        return list(reversed(result))
```

Felix passes the result of `get_turns()` as `messages` in `client.messages.create`.